Earlier turns become fixed on Claude Sonnet 5.6 once a Messages API conversation sends thinking blocks back to the model. Thinking blocks are the `thinking` content blocks from previous responses. Everything positioned ahead of them has to be resent exactly as it originally went out. Rewording, trimming or otherwise altering that preceding content breaks one of the model's request rules, and the call can return a 400 error.